**Which credentials do the work-queue calls need?**

*New to Claude Managed Agents self-hosted environments. I have an API key and an environment key. Which one goes with `stats` and `stop`, and can I export both on the worker server to keep things simple?*

Use the API key. `stats` and `stop`, found under `client.beta.environments.work.*`, are control-plane calls: they authenticate through `x-api-key` and use the `managed-agents-2026-04-01` beta header. The environment key is the worker's credential and isn't the one for these calls.

Don't export both on that server. `ANTHROPIC_API_KEY` is scoped to your organization, and setting it on the worker host exposes it to the agent's tool calls, which run there. Make the monitoring and control calls from a machine other than the worker host.